Rebuild as an agentic company or be out-shipped by rivals: that was the conclusion one North American speech-AI startup reached before redoing its engineering on Claude, end to end. The startup is Deepgram, and its internal name for the rebuild is DG2, according to Anthropic's case study. Deepgram's business is speech models for software, covering speech-to-text in real time, text-to-speech, and a Voice Agent API that comes with Claude built in.